**We fetch Message Batch results on the Claude API today and may add AWS and Google Cloud. Will each one need its own `anthropic-version` value?**

Anthropic's curl examples for Retrieve Message Batch results use a single value everywhere. The Claude API, Claude Platform on AWS, and Google Cloud (Anthropic managed) examples all send this header:

```bash
-H 'anthropic-version: 2026-10-21'
```

What changes between the three examples is the URL, the authentication and how the workspace is given. The Claude API example passes an API key as a bearer token, the AWS example signs with AWS SigV4, and the Google Cloud example uses a `gcloud` access token. The `anthropic-version` header is listed as an optional string for this endpoint, but every example includes it.